A change block in the `PLAN.md` template of Anthropic's single-agent-loop-kit records the details of one change. It lists tasks that changed score, each with its cause from the trace, and tasks that changed route but not score, with what the new route costs. It notes what was edited in the main agent's prompt and tool list, what was checked with no model (unit tests, direct tool calls), and what was skipped or not measured. Reruns, if any, are logged with variant names, the commit each side ran on, and each task over all reps.